A freelance programmer is writing a Windows app for online dance classes. His first idea is to start showing each student's camera the moment that student enters the room, and he wonders whether that is the right moment.

For the Zoom Video SDK on Windows, it is not. The Zoom plugin for Claude (anthropics/knowledge-work-plugins) marks this as important in its reference for `IZoomVideoSDKDelegate`, the SDK's event callback class: subscribe to video in `onUserVideoStatusChanged`, not in `onUserJoin`. When a video subscription fails, the SDK reports it through a separate callback that carries the reason, the user and a handle.

```cpp
void onUserVideoStatusChanged(IZoomVideoSDKVideoHelper* helper,
                              IVideoSDKVector<IZoomVideoSDKUser*>* userList) override {
    // IMPORTANT: Subscribe to video here, not in onUserJoin
}

void onVideoCanvasSubscribeFail(ZoomVideoSDKSubscribeFailReason reason,
                                IZoomVideoSDKUser* user, void* handle) override {
    // Called when video subscription fails
}
```

He moves his subscription code into the first method and logs failures from the second.